Spend limits define the highest monthly cost that Claude API usage can reach. They are one of the two kinds of limit attached to every usage tier, the level on which an organization is placed automatically. The other kind, rate limits, counts requests and tokens per minute, while spend limits are measured in cost over a month. The Claude Console displays them at https://platform.claude.com/spending/spend-limits.